**Encryption keys** names the section for adding a customer-managed encryption key (CMEK) in both Claude Platform and Claude Enterprise, but the two products keep it on different pages.

* **Claude Platform:** the Data retention page in the Claude Console. If the section isn't there, select **Organization** from the dropdown menu at the top.
* **Claude Enterprise:** the Data and privacy page under **Organization settings** in claude.ai.

In either place, **Add key** starts the registration of a Google Cloud KMS key.